Priyanka leads security at a software firm where Claude is being adopted. She wants to know whether her team can oversee it the way they oversee their other systems, and whether her company's kind of account is covered.

Anthropic states the purpose in the Claude changelog: "New Compliance API integrations let IT and security teams govern Claude like the rest of their stack." The approach is to connect Claude to security and compliance tools that a team already runs. Anthropic introduced 28 such integrations, some in preview or coming soon at the time, built on the Claude Compliance API, which gives programmatic access to conversation content and activity events.

For the account question, the changelog entry lists two account types: Enterprise and API. Priyanka compares her company's account with those two before she plans any further.